**Q: Honestly, my team isn't even sure what we have running or who's responsible for half of it. Would Anthropic's "Cyber at the Frontier, Level 1" workshop touch on that?**

It does, in the part called "Know what you have." Participants in this Anthropic workshop build a systems inventory with Claude, meaning a list of the systems they operate. The inventory records two details for each entry: what the system runs and who owns it. Anthropic lists the inventory among the things attendees leave with and describes it as "started," so you should expect a beginning that your team continues afterward rather than a finished record.